After declaring aliased Anthropic provider blocks, each standing for a Claude API identity, you still have to tell Terraform what runs under which block. To hand a whole module to the block aliased `research`, put `providers = { anthropic = anthropic.research }` in the module call. To send a single resource to the block aliased `admin`, write `provider = anthropic.admin` inside it. The repository `anthropics/terraform-provider-anthropic` has a complete version in `managed-agents/multiple-identities`, where one module is used twice.